Limit resets are added to your account during the Claude Duet research preview to give you room to try it. A full limit reset refills both your five-hour session limit and your weekly limits. Pro plans get three, while Max and Ultra plans get one. You choose when to use each reset, in **Settings > Usage** on the web or in Claude Desktop. Any that remain unused expire on December 15, 2026.